**Q: I've always been told the structured result of an MCP tool call has to be a JSON object. Still the case?**

That rule predates SEP-2106, a Model Context Protocol (MCP) proposal created on 2026-01-06 that has reached Final status. Under it, `structuredContent`, the field of a tool result that holds the JSON output, accepts any JSON value that the tool's `outputSchema` validates. An object is one option among several: arrays such as `[1, 2, 3]` and primitives such as `"string"`, `42`, `true` or `null` are accepted too. The condition is conformance, meaning the value has to match the schema the tool declares in `outputSchema`. As the SEP is a historical record of the accepted design, the current MCP specification and changelog remain authoritative.